# What a Rollup Rule Is in TRES Finance

The TRES Finance plugin is the official TRES Finance plugin for Claude Code, covering blockchain accounting workflows, ledger management and transaction analysis. One of its skills, `tres-rollup-rules`, deals with ledgers that hold many small, repetitive entries. It needs the TRES Finance MCP connector in order to work.

The skill studies an organization's sub-transaction patterns, picks out groups of repetitive transactions, and proposes rollup rules based on that data. A rollup rule consolidates a group into a single aggregated entry for each interval, either daily or monthly, and the purpose is cleaner ERP integration. Listing and deleting rollup rules are also part of the skill's job.

## The four dimensions

Which sub-transactions a rule claims is determined by four dimensions taken together:

1. `internalAccount`, the wallet
2. the asset key
3. the platform
4. `balanceFactor`, the direction

Optional discriminating filters make the selection narrower. These filters cover fees, methodIds, subtxType, amount bounds and counterparties.

The second dimension is easy to confuse with the asset class. A class such as USDC can extend over many asset keys and chains, whereas a rule targets exactly one key. A single rule therefore cannot claim USDC sub-transactions held under several different keys.

## What happens to the raw data

Rolling up destroys nothing. TRES Finance always keeps the original raw sub-transactions, and they can still be viewed in the Rollup Breakdown report after they have been consolidated into a daily or monthly entry.